World Wide Technology's most recent Great Place to Work survey, as reported in Anthropic's case study on the company's use of Claude, measured how many WWT employees use AI. The share rose from 57% in 2025 to 80% in 2026, which is above the industry benchmark of 70%. More employees also said that they are excited about AI, that they trust it is used fairly, and that AI tools help them.